**I just added Bio Research to Claude and honestly have no idea where to begin. Is there a quick way to see what's in it?**

Use the `/start` command:

```
/start
```

In the Bio Research plugin for Claude, `/start` shows the available tools and helps you get oriented. There is a fair amount to look over, since the plugin consolidates 10 MCP server integrations and 6 analysis skills into a single package for life science researchers. After seeing the tools, you can pick one of the plugin's common workflows: literature review, single-cell analysis, sequencing pipelines, drug discovery research or clinical trial design.